By default, a lookup in the Claude Cookbook's retrieval augmented generation (RAG) example of July 2, 2024 yields up to five chunks, and only ones scoring 0.75 or higher, so fewer may come back. Scores come from `np.dot(self.embeddings, query_embedding)`, where the query vector is produced by `voyage-2`, and candidates are visited best first. An empty database triggers a `ValueError`. The defaults are `k=5` and `similarity_threshold=0.75` on the Python method `VectorDB.search`.

```python
for idx in top_indices:
    if similarities[idx] >= similarity_threshold:
        example = {
            "metadata": self.metadata[idx],
            "similarity": similarities[idx],
        }
        top_examples.append(example)
        if len(top_examples) >= k:
            break
```